To keep a record of how it uses AI, an investment firm stores prompts and responses in its compliance archive. Anthropic's guide "The AI investment firm" names two ways of capturing them there: through the firm's cloud logging, or through the Compliance API that Anthropic offers on Enterprise plans.